**What happens to a tool-argument chunk before it reaches your server**

Suppose Claude is streaming arguments for a tool whose top-level keys are `abstract` and `meta`. The first chunks of `abstract` stay on the Anthropic API's side until the whole value has been written. That finished key and value are checked against the tool's schema, and only then are the held chunks released together. The `meta` object goes through the same wait, check and release. This buffering is the API's JSON validation, which applies by default unless fine-grained tool calling is enabled.